Cyera describes itself, in its Claude Marketplace listing, as building "the trust layer powering enterprise AI transformation." By the listing's account, teams use this layer for two things: controlling exactly what data their AI can reach, and governing what happens next. Cyera is listed there as an AI Security Platform powered by Claude.